Before agreeing to a trial, the technology lead at a wealth firm has one question: will the new assistant reach the platforms the firm already pays for? Her firm holds assets at Charles Schwab, reports through Orion and signs documents with Docusign.

All three appear on Anthropic's list for Claude for Financial Advisors, a plugin for Claude. It connects to custodian, portfolio, planning and CRM (customer relationship management) systems: Addepar, BlackRock, Charles Schwab, Envestnet, iCapital, Orion, SS&C Black Diamond, Vanguard, Wealthbox, Wealth.com and Zocks. It also works with Microsoft 365, Salesforce, Docusign and Box.

Had her custodian or CRM been missing, Anthropic asks firms to let it know. The company says the directory of connectors keeps growing and that it wants to hear which platforms matter most to a practice.